Reading from one client's matter while working on a different one is ruled out by the matter-workspace skill in the employment-legal plugin of Anthropic's claude-for-legal GitHub repository, whose purpose is to keep each engagement's context separate. The skill allows a single exception for Claude: reading across matters is permitted only when the practice-level CLAUDE.md has `Cross-matter context` set to `on`.